**Reads under `/cma-server/` that return `400` in Managed Agents 0.20.0**

On self-hosted Claude Managed Agents 0.20.0, reads of `sessions/{id}/sandbox`, `sessions/{id}/egress`, `environments/{id}/sandbox_options` and `admin/model_requests/{message_id}` under `/cma-server/` fail with `400` when one more beta value is missing. Supply it request by request, not through the client's default headers. Timing depends on your starting release: if you run 0.17.0 or earlier, wait until the upgrade is finished. The value is `self-hosted-2026-12-01`, added to whatever the `anthropic-beta` header already holds:

```
anthropic-beta: self-hosted-2026-12-01
```